`enabledPlugins`, a project's list of plugins to enable, was handled differently by interactive Claude Code sessions from version 2.1.349, released December 16, 2026. When the project's `extraKnownMarketplaces` (the additional plugin marketplaces it declares) were set up, interactive sessions stopped loading plugins from that list that were not installed. There were two ways to get them: install the plugins, or run `/reload-plugins`.